**Skills and their plugins in claude-automation-recommender**

According to the `claude-automation-recommender` skill in Anthropic's claude-code-setup plugin, Claude Code skills are created at `.claude/skills/<name>/SKILL.md`, and some are also available through plugins:

| Signal | Skill | Plugin |
|---|---|---|
| Building plugins | skill-development | plugin-dev |
| Git commits | commit | commit-commands |
| React/Vue/Angular | frontend-design | frontend-design |
| Automation rules | writing-rules | hookify |
| Feature planning | feature-dev | feature-dev |